Two values look unrelated to the developer of a climbing gym's route-description generator: a URL typed into the Claude Console and a line in SPIRE Server's config. She needs tokens to state who issued them in a way Anthropic recognizes.

For Workload Identity Federation (WIF) with SPIFFE, the two must be equal. SPIRE's `jwt_issuer` server setting becomes the `iss` claim of each JWT-SVID (the workload's signed JWT), and it has to match the `issuer_url` registered for the federation issuer. In `discovery` mode, that value is the public URL of the OIDC discovery endpoint.

```text server.conf
server {
    trust_domain = "prod.example.com"
    jwt_issuer   = "https://oidc-discovery.prod.example.com"
    # ...
}
```

With this config she registers `https://oidc-discovery.prod.example.com` as `issuer_url`. Anthropic also requires `iat`, and SPIRE sets that claim automatically.